**How long do Claude Managed Agents transcripts persist?**

Session transcripts in Claude Managed Agents stay in place until you delete them, since sessions are stateful resources. The product, which is in beta on the Claude API, is classed as not eligible for zero data retention (ZDR). That classification has a single carve-out, which needs two conditions together: the Managed Agents deployment is self-hosted, and it falls under Legacy ZDR.